**Extra packages for two beta PHP platform clients**

Before using certain cloud platforms from the Anthropic PHP SDK, check that a companion package is present next to `anthropic-ai/sdk`. A project on Claude Platform on AWS uses the beta class `Anthropic\Aws\Client`, and the package it depends on is `aws/aws-sdk-php`. A project on Claude Models on Google Cloud (Anthropic managed) uses the beta class `Anthropic\GoogleCloud\Client`, whose needed package is `google/auth`. In each case the package is a soft dependency tied to that client.